**Does "stateless MCP" only matter for HTTP servers? My Model Context Protocol server runs over stdio, so I assumed I could ignore it.**

It covers stdio as well. SEP-2575, "Make MCP Stateless", is a Standards Track proposal created on 2025-06-18 that now has Final status, and it calls it critical to apply the stateless principles consistently on every transport. Keeping `stdio` and `http` in sync lets developers learn the core protocol semantics once and use them everywhere. It also makes transport-agnostic libraries and tooling simpler to create, and it keeps the protocol from fragmenting into transports that behave in fundamentally different ways.

The SEP is preserved as a historical record of the accepted design and doesn't reflect later protocol changes. For authoritative requirements, check the current MCP specification and its changelog.